**Where do claude.ai project IDs come from? Our finance lead gave me project names to tag by cost center, but the API wants IDs.**

Three places supply IDs for the project tag endpoints (beta, header `ce-project-tags-2026-10-09`) when you need a classic project's ID or many IDs at once:

1. **Export CSV** on the spend by project or tag page, under Organization settings in claude.ai. It covers projects with spend, up to the last 30 days.
2. The Claude Enterprise Analytics API, which covers projects with activity in the period you request.
3. List projects in the Compliance API, which covers every project.

If you choose the third, keep its `read:compliance_user_data` scope on a separate key from the one that sets tags. That scope can read every chat, file, and project in your organization.